**Troubleshooting: `session.status_idle` never arrives in a Claude Managed Agents session**

*Symptom.* A client of Claude Managed Agents (beta) reads the event stream and waits for `session.status_idle`, the event that says the agent has stopped and wants input. The session keeps reporting `running`.

*Cause 1: a confirmation is pending while work continues.* When the agent has workflow runs open, or the session has async tools (which let the agent carry on while a call waits for you), a tool call can wait for approval without the session going idle. Stop using the idle event as the trigger. Watch for `agent.tool_use`, `agent.mcp_tool_use` and `agent.custom_tool_use` events, and respond immediately to each one whose `evaluated_permission` is `ask`.

*Cause 2: the interrupt is queued but not yet applied.* A successful send of `user.interrupt` means only that the event was queued. Look at the interrupt's `processed_at`: it remains null, and the session remains `running`, until the agent applies it. An in-progress model response ends immediately, while tool calls that are executing can make the interrupt slower to land.

*Cause 3: a workflow run outlived the interrupt.* An interrupt does not end any open workflow run. A run that is running can keep the session in `running`, so the idle event that usually follows an interrupt might not come.

*A related effect with async tools.* In these sessions the agent writes scripts and calls its tools from them. An interrupt ends the unfinished scripts on the threads it reaches and closes their calls. A call that was waiting for your answer on such a thread can therefore be closed by the time someone approves it.